**One plugin for claude.ai, Cowork, and Claude Code**

When some people in a Claude Team or Enterprise organization use claude.ai and Cowork and others are developers in the Claude Code command line, a single plugin can reach both groups. Two controls are involved: the plugin settings in **Organization settings**, and Claude Code managed settings for the command line. Choosing between them or combining them for that one plugin is known as rolling out a plugin to your whole organization.